**How to include chat and session tags in a usage or cost report**

Besides tags on projects, the Claude Usage and Cost Analytics API can report on tags that members add to chats and sessions. Tag reports are in beta, with the header `analytics-usage-cost-2026-08-24`. To include these tags, write `claude_apps` wherever a project tag request has `claude_project`.

**Check which tags members can apply.** Call List Project Tag Keys with an Enterprise Admin API key that has the `read:project_tags` scope. A tag can go on chats and sessions when its `allow_on_chats_and_sessions` field is `true`. Java and PHP call the field `allowOnChatsAndSessions`, and C# and Go call it `AllowOnChatsAndSessions`.

**Group or filter in a URL.** The group-by value begins with `tags.`, and the filter begins with `tags[`:

```
group_by[]=tags.claude_apps[cost_code]
tags[claude_apps][cost_code][]=CC-4410
```

**Filter with an SDK or the `ant` CLI.** Pass `tags` (`--tags` in the CLI, `Tags` in C# and Go), with each key and its values nested under `claude_apps`. That level is `claudeApps` in Java and PHP, and `ClaudeApps` in C# and Go. As JSON, the filter looks like this:

```json
{"claude_apps": {"cost_code": ["CC-4410"]}}
```

**Apply the project tag rules.** They carry over to these tags. A filter's keys and values are in the URL and can show up in request logs. Values are case-sensitive and keys aren't, and one request can filter by up to 20 tag values. A parent organization's key can't group or filter by these tags, so use a child organization's Analytics API key.